**Watching a Deno script's Claude traffic in a local proxy**

To see what her library-catalog tagging script sends, a developer starts a proxy on her laptop at port 8888. The script runs on Deno, and the snippet she copied from a Bun project passes the proxy as a URL string, which is Bun's form.

With the Anthropic TypeScript SDK, each runtime has its own proxy option inside `fetchOptions`, the object for custom `fetch` settings. Deno's version takes two steps: build an HTTP client that knows the proxy with `Deno.createHttpClient`, then pass it under the `client` key.

```typescript
import Anthropic from "npm:@anthropic-ai/sdk";

const httpClient = Deno.createHttpClient({ proxy: { url: "http://localhost:8888" } });
const client = new Anthropic({
  fetchOptions: {
    client: httpClient
  }
});
```

The import uses the `npm:` prefix, and the address sits in `proxy.url`. The SDK supports Deno v1.28.0 or higher.